Claude's prompt cache compares each request with stored content byte for byte, working from the front. The order is fixed: tool definitions are read first, the system prompt second, and messages last. At the first byte that differs, the match ends, and everything from that point onward counts as invalidated. The Claude API bills that invalidated portion as a cache write, where an intact match would have been billed as a cache read. Content after the edit loses its cached status even when its own text is unchanged.